**Q: My handler reads `result.error.message` on every workflow run end event and sometimes throws. Also, a teammate says we should scrub that message before it hits our logs. Who's right about what?**

The crash comes from reading `result.error` unconditionally. On `workflow_run.status_ended` in Claude Managed Agents (beta), that object exists only when `result.type` is `"error"`, and the event has no top-level `error` field to fall back on. In Python:

```python
result = event["result"]
if result["type"] == "error":
    print(result["error"]["type"], result["error"]["message"])
```

Scrubbing isn't needed. The `message` is a short sentence written by the server, contains no content from the dynamic workflow run, and is safe to log.